Charts 05 through 09 in Task 4 (Chart Generation) of the initiating-coverage skill, published in `anthropics/financial-services`, profile the company, and each takes its content from one part of the Task 1 company research document. chart_05 Company Overview uses Company Overview, chart_06 Key Milestones uses Company History, chart_07 Org Structure uses Management Team, chart_08 Product Portfolio uses Products & Services, and chart_09 Customer Segmentation uses Customers & Go-to-Market.